The eligibility mark for Enterprise Frontier Safeguards (EFS), which a platform sets on a customer's user profile, covers that one customer only. For this reason the marked user profile must never be reused for a different customer. The user profile assigned to a customer is also meant to stay the same. When a change can't be avoided, the limit is one change in any 30-day period.